Several times a week, an architecture studio records design decisions with Claude Cowork. Hana, the studio manager, doesn't want to explain again at each sitting how a log entry should be laid out.

A project solves this. The studio already keeps a Decisions/ folder that holds its running decision log, the file to which Claude appends each new entry, and Claude has access to that folder in the Claude desktop app. For a team that logs decisions regularly, the recommended step is to create a project from that folder so that the log format stays attached. Hana creates the project from Decisions/, and the format remains with the folder when she brings Claude the next thread about materials, deadlines or client changes.